The beta header `fine-grained-tool-streaming-2025-05-14` is not supported with client toolsets in the Claude Messages API. Sending it alongside `computer_toolset_20260801` or `browser_toolset_20260801` results in an `invalid_request_error`. Streaming itself still works with these toolsets: the `input` of each member tool call is delivered whole, in a single `input_json_delta`.